**How do I see which encryption keys and buckets a user profile has for Claude on Google Cloud's Agent Platform, and the status of each region?**

Call the Get Google-Managed Data Controls endpoint, which belongs to the beta User Profiles Providers group in the Claude API. It is a GET request with the profile's ID in the path:

```
GET /v1/user_profiles/{user_profile_id}/providers/google/data_controls
```

Replace `{user_profile_id}` with the ID of the profile you want to inspect. The response gives that profile's encryption keys and storage buckets for Claude on Google Cloud's Agent Platform, along with the status of each region. To change any of these settings, the same path accepts a POST request, which is the separate Update Google-Managed Data Controls endpoint.